A systolic blood pressure reading of 120 is the measurement used in the vital-signs example of the `fhir-developer` skill, part of Anthropic's Claude for Healthcare plugin. Its unit is given twice, once as the text `mmHg` and once as the code `mm[Hg]` from `http://unitsofmeasure.org`:

```json
"valueQuantity": {"value": 120, "unit": "mmHg", "system": "http://unitsofmeasure.org", "code": "mm[Hg]"}
```

What was measured is stated separately in the `code` element of this FHIR R4 Observation, which uses the system `http://loinc.org` and the LOINC code `8480-6`, displayed as "Systolic blood pressure".